Felix runs a recipe blog and learns from a reader that Claude cited one of his posts in an answer. He would like that content removed and does not know whom to ask. The citation came from web search, the feature in the Claude apps that lets Claude search the live internet and include source links in its responses. For content removal requests, Felix should visit the Claude Help Center page titled "Report, block, and remove content from Claude," located at https://support.claude.com/en/articles/10684638. That page is separate from the Online Safety Contacts page, which is the destination for web search questions or support. Because Felix is asking for removal and is not raising a general question about web search, he opens the "Report, block, and remove content from Claude" page.